**Old token counts times new prices: valid estimate?**

*I have a spreadsheet of prompt sizes measured on Claude Haiku 4.5. Can I just paste in the Haiku 5.5 rates?*

That updates only half of the calculation. The counts themselves are out of date, because Claude Haiku 5.5 uses a different tokenizer that yields approximately 30 percent more tokens for the same text, with the exact increase depending on the content. Run token counting on your prompts again with `model` set to `claude-haiku-5-5`, and replace the old numbers. Then apply Claude Haiku 5.5's own prices, noting that they are higher for long prompts, so the largest entries in your spreadsheet need the long context rates checked.